An agent on a newly configured self-hosted Claude Managed Agents server has no built-in way to search the web or read a page, because the tools for those jobs are disabled by default there. Searching belongs to the tool named `web_search`, and reading pages belongs to the tool named `web_fetch`. When an operator enables them, the searches and page reads go through the server's inference provider.